Not every error you find while auditing Anthropic's calls to your AWS KMS key signals a problem. Certain error entries are an expected part of the log. The log in question is AWS CloudTrail, and the calls come from customer-managed encryption keys (CMEK), the Anthropic feature in which your key wraps the data keys that encrypt your stored data.